**Q: "Rubber-stamp fraction" in the oncall-kit repo: how is it defined, and where does it show up?**

In Anthropic's On-Call Kit, where Claude posts a first-pass diagnosis when an alert fires and a human decides what to do, the rubber-stamp fraction is the share of the week's diagnoses that a human acted on with no recorded verification step. The kit's `eval/replay.md` spells out what that absence looks like: no evidence link clicked, no pushback, and no independent check noted in-thread. The number is trended in the weekly handoff, next to false pages. It is one of the three operational metrics that the kit tracks every week.